Where you edit the settings of a self-hosted Claude Managed Agents server depends on how you deployed it. On Kubernetes, open your values file and change the YAML that the server Helm chart receives as its `server.config` value. With Docker Compose, look in the directory of the extracted archive that holds `docker-compose.yml`. The settings file beside it is named `compose.config.yaml`.